Whether an agent gets the web tools in Claude Managed Agents (beta `managed-agents-2026-04-01`) depends on one test: does the job, as it was described, need the web? A yes justifies turning a web tool on. A general-purpose or open-ended job does not pass the test, so the tools stay off. The switch is `enabled`, set per tool for `web_fetch` and `web_search` in the `configs` array of `agent_toolset_20260401`, for example `{ "name": "web_fetch", "enabled": true }`.